Picsart Media Studio is a Claude marketplace plugin for videos and images, and adding captions is among its listed uses. The example prompt under "Add Captions" reads, "Transcribe this interview and add captions that highlight each word as it's spoken." Two steps are requested there: a transcription of the interview, and captions with word-by-word highlighting.